**Q: I've used standards progressions for years. How is Claude supposed to use a prerequisite standard when it differentiates an ELA lesson?**

As a starting point for the below-level scaffold. The English language arts (ELA) reference of Anthropic's `k12-lesson-differentiation` skill covers the case where the Learning Commons Knowledge Graph, the connector that gives Claude access to academic standards and their progressions, names a prerequisite standard. Claude is told to identify what reading or writing skill students already have from that standard. It should then build the below-level scaffold to bridge from that prior skill to the grade-level task, which remains the destination.